**I've used `requests` for years. Any reason not to use it inside an Agent SDK tool?**

Yes. A Claude Agent SDK `@tool` handler in Python is an `async def` function, so it runs on an event loop, the mechanism that schedules asynchronous work. A blocking HTTP call inside the handler holds up that loop. The Agent SDK workshop (`anthropics/agent-sdk-workshop`) recommends async HTTP for this reason: use `httpx.AsyncClient`, not `requests`, and await the call.

```python
async with httpx.AsyncClient() as client:
    resp = await client.get(
        "https://your-kb.example.com/api/search",
        params={"q": query},
    )
```

Here `query` is the input that the handler read from its `args` dict, and the URL stands in for your own service.